# Design note: an inventory tool on the Anthropic Go SDK

**Goal.** A small Go tool lists models, message batches, files and skills through the Anthropic Go SDK (anthropic-sdk-go), looks up a single model, and deletes files and skills on request.

**Constraint.** One helper typed to a single page type cannot accept all four list results, because the SDK's list methods return two different generic pagination types.

| Method | Params type | Endpoint | Returns (with `error`) |
|---|---|---|---|
| `client.Models.List` | `anthropic.ModelListParams` | GET /v1/models | `*pagination.Page[anthropic.ModelInfo]` |
| `client.Messages.Batches.List` | `anthropic.MessageBatchListParams` | GET /v1/messages/batches | `*pagination.Page[anthropic.MessageBatch]` |
| `client.Files.List` | `anthropic.FileListParams` | GET /v1/files | `*pagination.PageCursor[anthropic.FileMetadata]` |
| `client.Skills.List` | `anthropic.SkillListParams` | GET /v1/skills | `*pagination.PageCursor[anthropic.Skill]` |

Each list method is called as `List(ctx, params)`, with `ctx` being a `context.Context`.

**Decision.** The tool has two helpers. The one for `*pagination.Page[...]` serves models and batches, and the one for `*pagination.PageCursor[...]` serves files and skills.

**Single-model lookup.** When the user supplies a model ID, the tool skips the list and calls `client.Models.Get(ctx, modelID, query)` with `anthropic.ModelGetParams`. That call sends GET /v1/models/{model_id} and returns `(*anthropic.ModelInfo, error)`, the same item type that appears in the model list.

**Deletion.** Files and skills each have a delete method with a dedicated result type:

- `client.Files.Delete(ctx, fileID, body)` takes `anthropic.FileDeleteParams`, sends DELETE /v1/files/{file_id} and returns `(*anthropic.DeletedFile, error)`.
- `client.Skills.Delete(ctx, skillID, body)` takes `anthropic.SkillDeleteParams`, sends DELETE /v1/skills/{skill_id} and returns `(*anthropic.DeletedSkill, error)`.

The IDs `modelID`, `fileID` and `skillID` are all of type `string`.